**Will my agent's system prompt show up in Terraform state?**

*We define our Managed Agents setup with the Anthropic Terraform provider. I've always thought of state as IDs and little else, so I figured the prompt text lived only on Anthropic's side.*

State holds more than IDs. For Managed Agents resources handled by the Anthropic Terraform provider (in beta), it contains agent system prompts, custom tool schemas, memory content, and any skill files whose text you wrote with the `content` argument. Terraform stores these in plain text, and plan output shows the same values, including in CI logs and pull-request comments. A skill file supplied through `source`, a path on disk, is stored only as a hash. Vault credential secrets and a deployment's GitHub repository token are write-only and are never stored.